**Q: I'm not using Auto mode, so why was Claude blocked from typing on an external page in Claude Desktop's Browser pane? I thought the safety classifiers only ran in Auto.**

What matters is whether auto mode is *available* for the Code tab session, not whether you selected it. When it is, its safety classifiers review Claude's write actions on external pages, such as typing, in every permission mode. The one exception is that Claude Code v2.1.345 or later can skip the review in Bypass permissions mode.

An action that the classifiers flag is blocked, or needs your approval after repeated blocks. Auto mode requires Claude Opus 4.6 or later, Sonnet 4.6 or later, Haiku 5.5, or a Fable model, and administrators can turn it off.